A documentation generator produces very long reference manuals. Because the synchronous Messages API caps output at 128K tokens on models such as Claude Haiku 5.5, the developer generates pieces and stitches them together.

The Message Batches API offers a higher ceiling in beta. With the `output-300k-2026-03-24` beta header, a batch request can produce up to 300k output tokens on these models:

- Claude Opus 5.5, Claude Opus 5, Claude Opus 4.8, Claude Opus 4.7 and Claude Opus 4.6
- Claude Sonnet 5.5, Claude Sonnet 5 and Claude Sonnet 4.6
- Claude Haiku 5.5

The developer picks a listed model, submits the manuals through the Message Batches API and includes the header. Claude Mythos 5.1 is not among the models listed for this header, so plans for that model should use its stated 128K maximum output.